**Right now I poll every minute to learn whether my Claude Managed Agents cron job went through. Is there a push option? I also want to hear about it when a teammate pauses the job.**

Webhooks cover both needs for scheduled deployments, the beta feature (header `managed-agents-2026-04-01`) that starts agent sessions on a cron schedule. The outcome of each scheduled run, whether started, succeeded or failed, arrives as a `deployment_run.*` event. Changes to the deployment itself arrive as `deployment.*` events: created, updated, paused, unpaused, archived and deleted. Your teammate's pause falls in that second group.

One gap matters when you test the handler. Manual runs, the ones you trigger on demand, do not emit `deployment_run.*` webhook events, so silence after a manual run is expected.